**Approving a spend limit increase without emailing the member**

By default, a member whose spend limit increase request is approved through the Claude API receives an email from Anthropic. A caller who does not want that message sent can turn it off in the body of the same approval call. The switch is an optional boolean named `suppress_notification`, accepted by the Approve Spend Limit Increase Request endpoint next to `amount` and `period`.

```json
{
  "amount": "50000",
  "period": "monthly",
  "suppress_notification": true
}
```